**`thread.stream(...)` in Python, TypeScript and Ruby**

`thread.stream(...)` is the shared name that three Claude SDKs use to stream a turn on a message thread, a beta feature that needs the `message-threads-2026-08-12` header (the helper adds it). The completed response comes from the stream object, under a name specific to each language:

```text
Python:      stream.get_final_message()
TypeScript:  stream.finalMessage()
Ruby:        stream.accumulated_message
```

Read the stream all the way through, because the helper records the response at `message_stop`.